# Setup log: an afternoon registering an issuer and a rule

These notes record a first configuration of Workload Identity Federation (WIF), in which an issuer describes the identity provider that signs JWTs and a rule decides which JWTs earn a short-lived Anthropic access token.

**13:10.** Tried the issuer with an `http://` address. Anthropic returned `400 invalid_request_error` with `issuer_url: url must use https scheme`. URL validation messages start with the field name, whether the culprit is `issuer_url`, `jwks.discovery_base` or `jwks.url`.

**13:25.** Listed the requirements for a URL that Anthropic connects to: the `https` scheme, port `443` (explicit or default), and a public DNS hostname resolving to public IP addresses. IP literals are not accepted.

**13:40.** Our tokens carry an internal hostname in `iss`, but the JSON Web Key Set (JWKS) is published on a public host. Chose `explicit_url` mode and put the public address in `jwks.url`. In this mode Anthropic does not fetch `issuer_url`; it compares the string to `iss`, so an internal hostname or non-standard port is fine there. `inline` mode, or `discovery` mode with `jwks.discovery_base` set, would allow the same.

**14:05.** Started on the rule. Creation needs either `workspace_id` or `applies_to_all_workspaces` set to `true`. The boolean enables a rule in every workspace of the organization, which is wider than this workload needs.

**14:15.** Picked the staging workspace's `wrkspc_...` ID, since the named workspace supplies the quota, billing and rate limits for tokens minted under the rule. Confirmed both prerequisites: the workspace belongs to our organization, and the rule's target service account is a member of it.